While testing a keyword filter for a film studio's unreleased titles, a developer sees an inconsistency. A document containing a title is denied, but a screenshot of the same page gets through.

The filter runs as the AI security server for Inference hooks, the Claude Enterprise feature that requests an allow or deny verdict before inference. What the server receives for a prompt check is a prompt frame, the request body that holds the transcript. For an attachment, the frame can include metadata and extracted text. It never includes raw file bytes or raw image bytes, so prompt checks don't inspect image-only content such as a screenshot of a document.

Documents have a related gap: the transcript might contain only the parts that Claude reads as text. The developer should list both cases as known limits of the filter.